A policy analyst at a trade association is drafting a briefing on developments from September 2026. She wants the Claude model whose background knowledge reaches closest to that month, and she is deciding between an Opus model and a Sonnet model.

On training data, Claude Opus 5.6 and Claude Sonnet 5.6 are equal: both were trained on data up until October 2026. That date is their knowledge cutoff, the end of the data each model learned from. September 2026 falls before it for both, whereas Claude Opus 5.5 and Claude Sonnet 5.5 stop at June 2026. Choosing between the two 5.6 models therefore gains her nothing in recency. If the briefing later grows to cover November 2026 or beyond, either Claude Opus 5.6 or Claude Sonnet 5.6 may lack accurate information about those events.